`fallbacks` controls whether a request with a schema can move from a Claude 5.5 or earlier requested model to a model later than Claude 5.5 under server-side fallback, a Claude API beta. The later model is tried only if you list it. Its attempt follows its own rules and in rare cases stops with `schema_enforcement_failed`. Setting `fallbacks: "default"` skips those later models, so the refusal can stand. Listing one while the request has a strict server tool other than code execution returns a 400 error.